**Which attestation turns a failing check into a pass in the API?**

Only accepting the risk does. For an automatic control with a failing check, the Security posture endpoint of the Claude Compliance API gives a `passed` rating solely while an accepted risk is in effect. Attesting Completed changes the Security posture page to Passed, but the response keeps the rating at `failed`, hides the attestation as `null`, and reports the status `failed` even where `review` would otherwise appear. Attesting Failed preserves the status that the check produced. An unattested failing control reads `failed` or `review`.